The two founders of a solar-panel quoting service disagree. Their agent will run its roof-measurement scripts on company servers, and one founder believes the AI vendor "takes care of security" either way. The other wants a written list of chores.

The second founder is right. Running tools on your own machines is what Claude Managed Agents (beta) calls a self-hosted sandbox, and it follows a shared responsibility model. In every environment, Anthropic secures the parts it runs: session and work queue integrity, multitenant isolation, and agent-context minimization. Its security boundary stops at the sandbox.

The founders' list therefore covers image quality and runtime hardening, outbound network rules, storage and rotation of the environment service key, per-session credentials, isolation of untrusted workloads, process permissions, logged session content, and local copies of memory stores. Anthropic neither inspects nor verifies their image.